Up to 20 Printify products can get Etsy listing text from Claude in a single group, with a separate title and separate tags for every one. This fits a seller launching a new collection or holding many print on demand products. The skill responsible is `write-many-pod-listings`, found in the plugin Print on Demand Listings for Etsy.